The monitoring dashboard for a coding sidebar in a browser IDE tracks how long users wait before any output arrives. Most requests cluster together, but a small group starts noticeably later, and all of them were answered by the backup model.

That pattern follows from server-side fallback, the Claude Messages API beta that retries a refused request on another model inside one call. When the refusal comes before any output, the time to first byte includes the declined attempt, so the measured wait covers both that attempt and the fallback model's start.

The team can chart those requests separately by looking for a `fallback_message` entry in `usage.iterations`, and can allow for the extra attempt when setting alerts on first-byte time. Follow-up turns may avoid the delay: for about 1 hour, sticky routing can send later requests in that conversation straight to the fallback model, skipping an attempt that's likely to be declined.